next-steps is described in its README as a function-hooks plugin, with its hooks in the file `hooks/register.tsx`. It attaches to three hooks, each with one job:

- `turn.complete`: forks the session to ask for likely next prompts.
- `ui.render`: draws the suggestions as buttons on `AbovePrompt`.
- `turn.start`: hides the suggestions.

Together they cover generating, showing and removing the prompt suggestions that the plugin offers above the input box.